**Q: I came across something called ticket-triage in one of Anthropic's GitHub repos. What is it, and what do I get out of it?**

It is a skill in the customer-support plugin, which lives in Anthropic's GitHub repository anthropics/knowledge-work-plugins. The plugin is designed primarily for Cowork, Anthropic's agentic desktop application, and also works in Claude Code. The ticket-triage skill takes an incoming support ticket or customer issue and does three things with it: it categorizes the issue, prioritizes it, and routes it, meaning it recommends who should handle it. The result is a structured triage assessment, and that assessment comes with a suggested initial response to the customer.